A tuning loop that lasts many rounds, and may continue across several sessions, needs to resume after an interruption and show what was tried. Hill-climbing a Claude-powered app on a fixed eval meets both needs by writing its state to disk. When starting fresh, a working directory is created for this, at any spot that suits the repository, with `.claude/hillclimb/<flow-name>/` as the reasonable default.